**`archived_at`, timestamps, `display_name` and `metadata` on a new vault credential**

`archived_at` records when a Managed Agents vault credential was archived, and it is `null` in the sample response for a credential just created with `POST /v1/vaults/{vault_id}/credentials` (Claude API, beta). In that same response, `created_at` and `updated_at` carry an identical RFC 3339 timestamp. The `display_name` and `metadata` come back exactly as the request supplied them. The relevant fields:

```json
{
  "archived_at": null,
  "created_at": "2026-03-15T10:00:00Z",
  "updated_at": "2026-03-15T10:00:00Z",
  "display_name": "Example credential",
  "metadata": {"environment": "production"}
}
```